**Q: I want my Claude Managed Agents agent to run as an AWS IAM role. What does the ARN have to look like?**

In the beta Create Agent endpoint (POST `/v1/agents`, header `anthropic-beta: managed-agents-2026-04-01`), the `execution_identity` field sets the principal that the agent's runs execute as. For an IAM role, use type `aws_role` with a `role_arn`:

```json
"execution_identity": {
  "type": "aws_role",
  "role_arn": "arn:aws:iam::123456789012:role/my-agent-runner"
}
```

The ARN may be up to 2048 characters long and has to match this pattern:

```
^arn:aws(-[a-z]+)*:iam::[0-9]{12}:role/[\w+=,.@/-]+$
```

That means the account portion is exactly 12 digits, the service is `iam`, and the resource begins with `role/`. An ARN with an 11-digit account ID or a `user/` resource doesn't fit.